Both of Anthropic's product analytics APIs carry Claude Code metrics, each for a different kind of organization. The Claude Code Analytics API serves organizations that use the Claude Platform and reports, per user and per day, sessions, lines of code, commits, pull requests, tool acceptance, and estimated cost by model. The Claude Enterprise Analytics API serves Claude Enterprise organizations, and the Claude Code part of its user activity data lists each user's daily sessions, commits, pull requests, lines of code, and tool actions.